**How do I make Claude Desktop on 3P send Foundry traffic through our gateway? Can it be any URL?**

Set `inferenceFoundryBaseUrl`, shown in the app as **Azure AI Foundry base URL**. It is a string, available since version 2.110.0, and takes the full base URL of a gateway or proxy in front of Microsoft Foundry, path included, such as `https://llm-gateway.example.com/foundry`. That value replaces the default `https://RESOURCE.services.ai.azure.com/anthropic`.

Point it only at a gateway or proxy that you run. Requests carry the credential that the app would otherwise send to Foundry: the user's Entra ID token, the API key, or the output of the credential helper script. `inferenceFoundryResource` stays required and should name the resource behind the gateway.